Suppose a parent asks an application built on Claude Opus 5.5 about an over-the-counter medicine for their child, and the application has web search turned on. Before answering, Claude searches for the product's label and verifies what it found against an official copy of that same label, for instance on DailyMed. Claude Sonnet 5.6, Claude Haiku 5.5, Claude Sonnet 4.6, and Claude Haiku 4.5 are given the same search-and-confirm step. Two things produce the behavior: access to web search, and the model's medication dosing block, Anthropic's `<medical_guidance>` text, placed in the system prompt.